Deleting credentials comes last when a Claude Enterprise MCP tunnel is permanently removed. Working backward, the tunnel is archived before that, and every install of the tunnel stack is stopped before the archive. Each of these must be complete before the following one begins. The very first task belongs to an Owner or Primary Owner: removing all custom connectors pointing at the tunnel domain, on the claude.ai page **Organization settings > Connectors** at https://claude.ai/admin-settings/connectors.